How far can a spending cap be cut on a Claude Managed Agents (beta) session that has already done work? The floor is the list cost consumed so far, and the new cap has to be above it. Take a session capped at "2000" ($20, since amounts are in cents) that has consumed $8 of list cost. Lowering to "1000" is allowed, and so is raising to "3000", but "800" or "500" is not. The change is made to `budget` through UpdateSession, `POST /v1/sessions/{session_id}`.